A developer working in Claude Code on a user interface in uGUI or UI Toolkit, on 2D and tilemaps, or on Shader Graph has curated skills available for each of those subjects. The same holds for in-app purchases, localization, and multiplayer. All of these skills come from a single package, the Unity plugin, which is Unity's official plugin for Claude Code on the Claude marketplace.